**How Keycloak compensates for the grant checks it lacks**

A self-hosted Claude Managed Agents deployment signs workload authorization grants, and an authorization server must accept them. Keycloak, an open-source identity and access management server, can fill that role. It has three blind spots, however: it does not check a grant's `typ`, `agent_id`, or `resource`. Each gap is closed by a piece of configuration, which is why no setup step may be skipped.

The substitute for the `resource` check is isolation. A realm serves the agents of one deployment and a single MCP server with a single tenant. A second MCP server, or a second deployment, gets a realm of its own. If servers share a realm, one of them can obtain a token that another will accept.

A required claim stands in for the `typ` check. Only grants carry the claim `platform`, so Keycloak is told to demand it. The administrator creates a client profile containing a `jwt-claim-enforcer` executor that restricts `platform` to the value `managed_agents`. A client policy then applies that profile, with an `identity-provider-alias` condition naming the identity provider that represents the deployment.

Individual users replace the `agent_id` check. Every agent and every subagent has a Keycloak user of its own, belonging to no group. On the **Role mapping** tab, that user receives only the realm roles that correspond to the agent's scopes. Keycloak adds a role beginning with `default-roles-` by itself, and that role may remain.

| Check missing in Keycloak | What replaces it |
| --- | --- |
| `resource` | A dedicated realm |
| `typ` | The enforced `platform` claim |
| `agent_id` | One user per agent or subagent |